Scaling binder design beyond one GPU machine means sending every GPU step to a Kubernetes or Slurm cluster as a batch job, leaving the design brief and the checks unchanged. From any place where `kubectl` or `sbatch` is available, Claude Code prepares and submits one job per tool per batch, then chooses the next step from the logs and result tables. Anthropic's Binder Gauntlet guide calls this Route B. It warns that the route, though documented in `cluster/README.md`, has not yet been run on a customer's own cluster, and that `TOOLS.md`, the tool-calling file, should first be proven on Route A, the single-machine setup.